**Limiting paragraph width in a wide terminal with Claude Code**

In a wide terminal, you may want Claude's written paragraphs held to a narrower column while tables and code blocks still stretch across the whole window. Claude Code gained a setting with that behavior in release 2.1.282 (September 24, 2026): it caps the width of prose and leaves tables and code at full width. The setting is called `maxProseWidth`.